Between releases 0.3.332 and 0.3.335, the list of events that hooks can handle in the Claude Agent SDK for TypeScript gained two entries. The later one, from 0.3.335, came with the `InterruptHookInput` type and is named `Interrupt`. The earlier one, from 0.3.332, shipped with both an input type and an output type, and its event name is `PreSkillShellCommand`.